**A vendor email sparks a model change request**

After reading a product announcement, the operations head at a courier company asks whether the delivery-exception assistant should move to a different Claude model. The developer who owns it has no objective way to answer.

On Claude Platform, the decision to upgrade or change models follows four steps:

1. Build benchmark tests tailored to the use case, here late parcels, wrong addresses and damaged goods.
2. Run them with the assistant's real prompts and real data.
3. Compare how each candidate model performs.
4. Weigh the performance differences against the cost differences.

The first step deserves the most attention, since a good evaluation set is the most important part of the process. The developer therefore begins by collecting representative delivery exceptions into a test set before trying any other model.